**How many Claude buttons are there? Do they look different?**

*Designer asked me for the full set of Claude OAuth buttons. What exists?*

There are two. Claude Platform OAuth, currently in beta, gives applications a sign-in button, used for signing in with Claude, and a Linked billing button, labeled "Link your Claude organization". Your designer has only one look to account for, because both buttons share the same design. In Anthropic's samples, each is an `<a>` element with the `claude-button` class and the same inline logo. What separates them is the wording and the destination: the sign-in sample links to `/auth/claude`, while the Linked billing sample links to `/claude/billing/link`.